By default, a system message placed inside the Messages API `messages` array keeps reaching the model: each request that contains it delivers its text at the spot where it sits. That behavior corresponds to the value `"never"`. The only alternative, `"next_user_message"`, scopes the message to one turn and belongs to a beta enabled by the header `mid-conversation-system-clear-at-2026-08-21`. Both values go in the `clear_at` field of the `role: "system"` message.